`ping` `StreamEvent` messages keep reaching a Python Agent SDK host that sets `include_partial_messages` while Claude Code's stream watchdog waits out a response that a gateway behind `ANTHROPIC_BASE_URL` holds open with keep-alive pings. The stream watchdog is the check that aborts a request whose response body stops streaming. Treat these frames as evidence of liveness, and don't time the session out on silence. Before Claude Code v2.1.257, the frames stopped 5 minutes after the last real stream event.

```python
from claude_agent_sdk import ClaudeAgentOptions

options = ClaudeAgentOptions(include_partial_messages=True)
```